Project subagent discovery in Claude Code starts at the current working directory and walks upward. Every `.claude/agents/` directory between that starting point and the repository root is scanned for subagent definitions. These nested directories can collide: when more than one of them defines a subagent with the same `name`, Claude Code uses the definition that is closest to the working directory.